**Get Compliance Role, and the list endpoint beside it**

Get Compliance Role is the Claude Compliance API endpoint that returns a single role record by ID. Its companion, List Compliance Roles, returns a paginated list of the roles defined on one organization. A Compliance Access Key needs `read:compliance_org_data` for either one. The list call puts the organization's UUID in the path:

```bash
curl --fail-with-body -sS \
  "https://api.anthropic.com/v1/compliance/organizations/91012d09-e48b-438e-a489-1bebfd8fa6f9/roles" \
  -H "x-api-key: $ANTHROPIC_COMPLIANCE_ACCESS_KEY" \
  -H "anthropic-version: 2026-10-21"
```